Six years is the threshold to compare against your legal-hold or audit horizon when planning a Compliance API integration. Should you need activity metadata or local session transcripts, meaning transcripts of sessions on users' machines, for longer than that, export them to an archive you run, and do so during ingestion. The figure is the retention period that Anthropic sets for Activity Feed records.